Five pieces of information about an RBAC (role-based access control) Role can be read through the Anthropic Terraform provider: the role's ID, its name, whether it is built-in or custom, when it was created and when it was last updated. In that order, they map to these read-only attributes:

```
id
display_name
source
created_at
updated_at
```

All five belong to the data source `anthropic_beta_rbac_role`, which takes the role's ID as `rbac_role_id`. The provider is beta pre-release software.